**Q: I have a Claude Console organization with API access, so I assumed the plugin marketplace validation endpoint would work for me. Am I wrong?**

That assumption doesn't hold. The Plugins API, which includes Validate Plugin Marketplace Archive (`POST /v1/organizations/plugin_marketplaces/validate_archive`), is limited to Claude Enterprise organizations. A Claude Platform organization, also called a Claude Console organization, cannot use it.

One more exclusion applies: organizations that have HIPAA readiness enabled don't get the Plugins API either. To check an uploaded marketplace `.zip` with this endpoint, you therefore need a Claude Enterprise organization in which HIPAA readiness is not turned on.